An administrator who runs an LLM gateway other than a Claude apps gateway, and who wants Claude Desktop users to see the share used, reset time and spend for their limits, has to add one route to the gateway. That route is `GET /api/oauth/usage`, appended to the gateway's base URL: `https://llm-gateway.example.corp/claude` becomes `https://llm-gateway.example.corp/claude/api/oauth/usage`. With single sign-on through an identity provider or with a credential helper, this works from Claude Desktop 19.56994.0. With a static API key or the `x-api-key` auth scheme, the app never asks for limits.